Lucia, a graduate student automating data cleanup, wants to leave a terminal open for a long while, watching what Claude sends out through her local bridge, without the connection being closed during quiet stretches. Her bridge is a Claude Code channel, an MCP server that pushes events into a Claude Code session, and its outbound messages travel over an SSE stream at `/events`. With Bun, the HTTP listener is configured like this:

```ts
Bun.serve({
  port: 8788,
  hostname: '127.0.0.1',
  idleTimeout: 0,  // don't close idle SSE streams
  async fetch(req) {
    // route GET /events and inbound POSTs here
  },
})
```

The listener uses port 8788 on `127.0.0.1`. Setting `idleTimeout` to `0` is what keeps idle SSE streams from being closed, so `curl -N localhost:8788/events` keeps listening. Channels are a research preview, and Team and Enterprise organizations must explicitly enable them first.